**Two budget details I can't pin down for mixed-model sessions: whose price applies, and what wins if a thread is blocked on me?**

In a Claude Managed Agents (beta) multiagent session, each thread has its own model, and its consumption is priced at the model that served that thread. The coordinator's model does not set a rate for the whole session. A worker served by a cheaper model counts against the budget at that model's price, and every thread's spending goes toward the same shared cap, with no per-thread caps.

For the second question, a thread waiting on `requires_action` outranks the cap at the session level. Individual threads can still be paused with `stop_reason: budget_reached` at that moment, so read each thread's `session.thread_status_idle` event to see which ones stopped for budget.